**Q: What does it take to get an MCP extension accepted as Beta?**

An accepted Extensions Track SEP. Under SEP-3392 (created 2026-09-25), either an Extension Maintainer (a maintainer listed in the repository's `MAINTAINERS.md`) or the Working Group submits it under SEP-2133 and the SEP guidelines, and it is reviewed the same way as a Standards Track SEP. SEP-2133 already requires the proposal to identify the Working Group and the Extension Maintainers, and to come with a reference implementation in an official Model Context Protocol SDK. Once the SEP is accepted, the extension's specification moves to `specification/beta/<name>` in an `ext-<area>` repository.